The assistant message and the user message are the two places where partial output can go when a broken Claude Messages API stream is continued, and the model generation decides between them. For Claude 4.5 and earlier models, the new request includes the saved partial response as the beginning of a new assistant message. For Claude 4.6 and later models, the saved text goes into a user message that instructs the model to continue from where it left off. Neither form applies to a stream with structured outputs or strict tools, which is discarded and sent again.